Every Monday, Daniel skims journal alerts for new papers on plant pathogens. Whenever he opens an AI chat, he retypes the same background about his project. And when a new model is announced, he has no way to judge whether it would help him more than the last one.

Those three chores line up with the three things learners build in AI Fluency for Scientists (beta), a Claude Academy course. The first is a workspace where Claude already knows the learner's research, so Daniel can stop explaining it. The second is an agent that finds the new papers in his field and reports to him every week. The third is a benchmark of five tasks that shows whether a new model is better at his own work. The course is for working life scientists and assumes no AI experience.